An application that lets users pick an effort level and toggle thinking needs one validation rule for Claude Haiku 5.5, Claude Sonnet 5.5 and Claude Opus 5. With the toggle off, the choices `xhigh` and `max` must be unavailable, since the Claude API rejects those pairings with a 400 `invalid_request_error`. Off means `"disabled"` on Claude Haiku 5.5 and Claude Opus 5, and `"between_tools"` on Claude Sonnet 5.5. The largest value that can then go into `output_config.effort` is `high`; going above it calls for adaptive thinking.